A developer who wants visitors to register for an app, and log in to it afterward, using the Claude account they already have can offer exactly that. Both account creation and sign-in are covered. The feature that makes a Claude account usable in a third-party app this way is called Sign in with Claude, and it is in beta.